Every ten minutes, Callum leaves his design review to check whether any background Claude Code session is waiting on him. Usually none is, and sometimes one has been blocked for a while.

Agent view, the research-preview screen opened with `claude agents`, can tell him instead. In Claude Code v2.1.198 it began sending a notification through the `preferredNotifChannel` setting's channel when a background session needs input, finishes, or fails. The same release made agent view fire the `Notification` hook with one of two types, `agent_needs_input` or `agent_completed`. On v2.1.198 or later, Callum can rely on the notification from his `preferredNotifChannel`, or have a `Notification` hook react to `agent_needs_input` when a session has a question for him.